Printing only the opening text block of a reply from the Claude Messages API, without surrounding quotation marks, takes two shell steps. First store the JSON with `response=$(curl -s https://api.anthropic.com/v1/messages ...)`, where the dots stand for the headers and request body. Then select the earliest block whose type is `text` and output its `text` field:

```bash
echo "$response" | jq -r 'first(.content[] | select(.type == "text")).text'
```

The selection is done by `first(...)` in `jq`, and the option that strips the JSON quotes is `-r`.